Priyanka is reviewing a teammate's pull request for their Claude connector's authorization server. The code confirms the signature on the token that Claude sends, then immediately hands back access. She suspects that checks are missing.

The token is an identity assertion, the signed JWT used in Enterprise Managed Auth on Claude Team and Enterprise plans, and a valid signature is only part of its validation. The authorization server first checks that `iss` is an issuer registered for the workspace, meaning the customer's tenant in the developer's product. It fetches that issuer's keys and verifies the signature with them. It then validates five more values: `typ`, `aud`, `client_id`, `exp` and `jti`. The access token is returned after these steps. Priyanka asks her teammate to add the registered-issuer check and the five validations before she approves the change.